**Writing an argument list in a macOS profile or Windows registry**

Administrators who configure Claude Desktop on 3P with a macOS configuration profile or the Windows registry enter array-typed keys as JSON strings. To pass `--environment production` to the credential helper (the program that supplies the inference token), they store one string whose content is `["--environment", "production"]`. The key that receives this string is `inferenceCredentialHelperArgs`.